A new rule has landed on Amara's desk at a logistics firm, and she has to work out where the company's written policies differ from it. Her manager also keeps asking which problems found earlier are still unresolved.

Two commands in the regulatory-legal plugin of Anthropic's Claude for Legal repository answer these questions:

```
/regulatory-legal:policy-diff
/regulatory-legal:gaps
```

The first diffs a regulatory change against the policy library, which is the comparison Amara needs for the new rule. The second opens the gaps tracker, showing what has been flagged and not closed, which answers her manager. The names differ in one place: the `gaps` command runs a skill called gap-surfacer, while the `policy-diff` command runs a skill named policy-diff.

Both results are drafts that a lawyer reviews and verifies.